**I added a connector on one channel's page in Claude Tag. It stays in that channel, right?**

That depends on whether the Slack channel is public. Access added on a channel's page, or brought by a bundle (a group of access items, such as credentials) applied to the channel, reaches that channel. When the channel is public, two things widen it. The access reaches anyone who joins, and it can also carry over to public code channels started from that channel. A code channel is a Slack channel dedicated to one piece of work. If you mean the access for a single channel and its current group of people, keep that channel private.